**What does `VectorDB` actually do in the Contextual Retrieval cookbook?**

In the Claude Cookbook's Contextual Retrieval guide (September 2024), `VectorDB` is a Python class that handles embedding storage and similarity search for the retrieval augmented generation (RAG) pipeline. It has three jobs:

1. **Embedding generation.** Text chunks are converted into embeddings, which are vector representations of the text, using Voyage AI's embedding model.
2. **Storage and caching.** The embeddings are written to disk so they don't have to be computed again, which saves both time and API costs.
3. **Similarity search.** Given a query, the class retrieves the most relevant chunks by cosine similarity.

The embeddings come from Voyage AI rather than from Claude, so the class talks to the `voyageai` library and uses a Voyage API key.